On large screens, content is capped at 1400px and centered in the layout planned for the Canopy project management app. The area gets 24px padding and the background color #FAF9F6, described as warm off-white. To show which sidebar item is active, the plan applies #D4A373, the accent color, as a background at 20% opacity. These values are set in prompts/canopy/BUILD_PLAN.md, a file in the GitHub repository anthropics/riv2025-long-horizon-coding-agent-demo, which Anthropic has archived.